**Remote connector requirement for MCP App app tools**

A remote connector is the required origin for any MCP App view whose app tools Claude will call. A view is one rendered instance of the app's UI in Claude, and an app tool is an action that the view registers so that Claude can change what's on screen. Claude doesn't call the tools of a view that comes from a local server, such as one listed in the Claude Desktop configuration file. App tools also aren't available in every organization or conversation.